Nathan Baschez, founder and CEO of the writing platform Lex, said in Anthropic's case study: "AI can help you agonize less while writing, getting work done faster. But it can also push you to think more deeply about your content." He predicted that Claude, by facilitating fluid revisions and offering diverse perspectives, "will ultimately help create better writing for everyone."